# Briefing: valuation material in Task 5 of the initiating-coverage skill

**Context.** Task 5 (Report Assembly) of the initiating-coverage skill, part of the equity-research plugin in Anthropic's `anthropics/financial-services` repository, has Claude extract valuation tables from the financial model workbook and then write about them.

**Peer table.** Table 5, Comparable Companies, is read from the `Comparable Companies` tab that Task 3 added to the model. Its expected format is:

```
Company      Ticker  Mkt Cap  EV/Rev  EV/Rev  EV/EBITDA  EV/EBITDA  P/E   Rev     EBITDA
                     ($B)     LTM     NTM     LTM        NTM        NTM   Growth  Margin
[5-10 peers plus target, then statistical summary]
```

EV is enterprise value, LTM means last twelve months and NTM means next twelve months.

**Critical check.** Claude must confirm that five rows sit at the bottom of that table: Maximum, 75th Percentile, Median, 25th Percentile and Minimum. When this statistical summary is missing, the instruction is to report an ERROR.

**Discounted cash flow (DCF) tables.** Two are extracted. The DCF Assumptions table is the first 20 rows of columns A-C on the `DCF` tab, holding Assumption, Value and Source. The DCF Sensitivity Matrix comes from the `Sensitivity Analysis` tab, with WACC (weighted average cost of capital) values heading the rows and terminal growth rates heading the columns.

**Written coverage.** Valuation Methodology explains the DCF and its assumptions, gives the rationale for the comparables, treats precedent transactions if applicable, reconciles and weights the methods, and derives the price target. Just ahead of it comes Growth Drivers, which presents 3-5 key drivers with quantified opportunities, a timeline and milestones, and evidence from the model.